The growth-pulse skill in Anthropic's Small Business plugin is the growth-side twin of business-pulse, the skill that covers finance. Its instructions say to use it whenever an owner asks how marketing or sales is performing, whether a campaign paid off, where leads are coming from, why the pipeline is stalling, or which products are moving. Sample phrasings include "is my marketing working" and "growth check." The skill applies even when the owner names one channel and not growth overall.